**Q: What does Spotify's head architect advise CTOs to do as agents start writing code?**

Niklas Gustavsson, Spotify's Chief Architect and VP of Engineering, advised them not to ignore investments in foundational capabilities. Anthropic's Boris Cherny asked him in an Office Hours interview for advice to CTOs and engineering leaders, and Gustavsson named test automation, verification and standardization. He said teams need the same engineering practices they had before, and that these still apply although they might look different. In his words, "There's a new actor in your code base, but the fundamentals seem to apply equally well." He limited the claim to his own experience, adding, "At least that's been the case in our environment."